# Decision guide: which pagination scheme does this Compliance API endpoint use?

List endpoints in the Claude Compliance API paginate in one of two ways. Both use cursors, strings that mark a position in the results, and in both the cursor is opaque: you copy it from a response and never build or edit it.

| Endpoint | Request parameter | Value to copy | Stop when |
| --- | --- | --- | --- |
| Activity Feed, chats, chat messages | `after_id` or `before_id` | `first_id` or `last_id` | `has_more` is `false` |
| Organizations, users, roles, role permissions, groups, group members, projects, project attachments | `page` | `next_page` | `has_more` is `false` |
| Local sessions, remote sessions, session messages | `page` | `next_page` | `next_page` is `null` |

**For activities, chats or chat messages,** take `first_id` or `last_id` from the previous page. Do not derive a cursor from an object's ID. An undecodable value returns a 400 `invalid_request_error`, worded differently by endpoint. The Activity Feed repeats the offending value when it is neither a cursor the API issued nor a well-formed activity ID:

```text
Invalid activity_id format: 'activity_invalid123'
```

The chat and chat message endpoints name the parameter instead:

```text
Invalid pagination cursor for 'after_id'
```

**For directory or project data,** pass `next_page` unchanged as `page`, and check `has_more` after each response. A malformed token produces the same status and error type, with a message specific to that endpoint.

**For sessions or session messages,** the `page` token works the same way, but the stopping test differs. Session endpoints do not return `has_more`, so a pagination helper shared across endpoints must test `next_page` for `null` on these routes.